**Endpoints and fields that stay eligible under both arrangements**

To learn a token count before sending a request to Claude, call `/v1/messages/count_tokens`. That feature, token counting, is marked "Yes" for zero data retention (Legacy ZDR and Enterprise Frontier Safeguards ZDR, in beta) and for HIPAA readiness. On `/v1/messages`, the same holds for `inference_geo` (data residency), the `search_results` source (search results) and citations. It also holds for `role: "system"` messages, which take the standard inference path and leave nothing stored server-side afterward. These are called mid-conversation system messages.